**When the logged history looks clean but thinking still breaks**

Suppose an application's stored conversation objects appear identical from turn to turn, yet the Claude API reports that preserved `thinking` blocks fail the prefix check. The record may be the problem. Rebuilding requests from ORM rows or domain models hides differences that arise while those objects are serialized again, and such differences are what the check detects. Take the capture at the HTTP layer so it shows the real request bodies.